**Q: Since Claude Code's server-managed settings come straight from Anthropic, they can't be tampered with on the way to a laptop, can they?**

They can under certain network conditions. Claude Code fetches server-managed settings, available to Team and Enterprise organizations, from `api.anthropic.com` at startup and refreshes them hourly during the session. If TLS validation is disabled, or if traffic is intercepted or redirected, the settings the client receives can be altered. This is one of the reasons server-managed settings count as a client-side control and not a security boundary. Endpoint-managed settings on MDM-enrolled devices give stronger enforcement guarantees.